Why would the start of an agent's reply be missing from a Claude Managed Agents stream? One cause is ordering: the client sent its `user.message` and opened the stream afterwards, and anything that happened in between was not delivered on that stream. The fix in the TypeScript SDK is to await `client.beta.sessions.events.stream(session.id)` before sending. This ordering is called stream-first.

```typescript
// 1. open
const stream = await client.beta.sessions.events.stream(session.id);
// 2. send while the stream is live
await client.beta.sessions.events.send(session.id, {
  events: [{ type: "user.message", content: [{ type: "text", text: "..." }] }],
});
```